Eligibility for zero data retention (ZDR) varies across Anthropic's products. Claude Code, for instance, can be covered through the Claude API's Legacy ZDR arrangement or through ZDR for Claude Code on Claude Enterprise. One product that does not support ZDR at this time is Claude for Excel.